`ThinkingConfigDisabled` in the Anthropic C# SDK turns thinking off, and Claude Opus 5 accepts it only under one condition: the request's effort level must be `high` or lower. Combining it with effort `xhigh` or `max` returns a 400. Claude Opus 5 defaults to `high` effort, which falls within the accepted range. The class is assigned through the `Thinking` property of `MessageCreateParams`.